**One header to keep after the advisor is gone**

Dropping the advisor tool from a Claude API request does not end the need for its beta opt-in. The history can still hold `advisor_tool_result` blocks, which carry the outcomes of earlier consultations of the advising model, and the opt-in has to keep coming so that those blocks are accepted. Over HTTP it is this header:

```
anthropic-beta: advisor-tool-2026-03-01
```

Python SDK code passes the same value as `betas=["advisor-tool-2026-03-01"]` to `client.beta.messages.create(...)`. The identifier, `advisor-tool-2026-03-01`, is also what calls that use the tool require in the first place.